**Node rules that drop echo requests from sandbox pods**

*My network plugin lets pings past policies, so self-hosted Claude Managed Agents sandboxes can ping each other. One iptables command on one node and I'm done?*

It takes two commands, one for IPv4 and one for IPv6, on each Kubernetes node that runs sandboxes. Have the node run both at every boot.

```bash
iptables -w -t mangle -I PREROUTING 1 -i veth+ -p icmp --icmp-type echo-request -j DROP
ip6tables -w -t mangle -I PREROUTING 1 -i veth+ -p ipv6-icmp --icmpv6-type echo-request -j DROP
```

Adjust the interface first. Replace `veth` with the prefix of the pods' interfaces, which `ip link` shows. When those interfaces have a `master`, such as `cni0` on k3s, write that name in place of `veth+`. Then ping one sandbox pod from another again and check for `100% packet loss`.